**The pip package for the Python Claude Agent SDK is spelled exactly like the import, `claude_agent_sdk`, correct?**

No, the two spellings differ. Python code imports from `claude_agent_sdk`, written with underscores, while the pip package name is `claude-agent-sdk`, written with hyphens. Both forms appear in the troubleshooting advice of the Agent SDK Development Plugin (agent-sdk-dev) in the anthropics/claude-plugins-official repository. Its README describes the problem as being unable to import from `claude_agent_sdk`, and it gives the hyphenated name in the command for checking that the SDK is installed:

```bash
pip show claude-agent-sdk
```

Use the underscore form in import statements and the hyphen form when referring to the package on the pip command line.